If you try to end someone's access on the **Users** page of the Claude government organization admin portal and the action in the **…** menu is turned off, check whether the person is a Primary Owner or a tenant administrator. A Primary Owner needs their role changed first, which an ordinary Owner can't do, because an Owner can't grant or remove the Primary Owner role. A tenant administrator needs their admin access removed first; that membership is managed on the **Admins** page. Until the applicable step is done, **Deactivate** remains off for that person.